Claude cannot register itself through Dynamic Client Registration when it auto-connects users to an MCP server behind an MCP tunnel, so the client has to be arranged another way. Auto-connect is Enterprise Managed Auth, available on Claude Team and Enterprise plans, which skips the OAuth consent screen for each user. Your authorization server can accept Claude's Client ID Metadata Document. Alternatively, you can create a client yourself and hand it to the administrator, who enters it as **Your own OAuth client**.